Spreadsheets, CSV data, dashboard screenshots described in text, or only the key numbers are all acceptable when a user has no analytics tool connected and wants a marketing report; Claude is instructed to request them. Manual pasting is unnecessary when a product analytics tool is connected, since the data is fetched automatically, and a connected marketing analytics tool adds a first step of finding the available accounts and platforms before that automatic pull. These rules come from the `performance-report` skill in Anthropic's Marketing plugin.